**Sign in to claude.ai…** is the button in step 1 of the import wizard in Claude Desktop on third-party (3P) that starts a direct import of claude.ai history. Clicking it opens claude.ai in the browser. The user signs in if prompted, picks an organization if the account belongs to more than one, and clicks **Authorize**. After returning to Claude Desktop, the user clicks **Fetch export**, and the wizard requests the export, downloads it, and displays what it found. Members of a claude.ai organization that uses customer-managed encryption keys can't import this way.